The `ai-readiness` private-equity skill in Anthropic's anthropics/financial-services repository lays out a five-step workflow. Step 1 connects to portfolio data. Step 2 runs a per-company scan. Step 3 ranks the opportunities across the portfolio. Step 4 finds the replays, meaning successful plays that can be run at multiple companies. Step 5 produces the output, a single page written for the operating partner.